**Q: What are my options for deciding who can write to Microsoft 365 through the remote connector: everyone, some people, or no one?**

Pick the control by who should have write actions in Claude Desktop on 3P. Three controls are enforced in Microsoft Entra:

- **Every remote connector user:** open the admin consent link and select **Accept**.
- **Specific users:** revoke the write scopes for the tenant, then grant them user by user.
- **Nobody:** revoke the write scopes.

A fourth control works by device and is enforced in Claude Desktop managed configuration. To give write actions only to users on devices you choose, block the write tools with `toolPolicy` on the other devices, inside the `m365` entry of `managedMcpServers`:

```json
"toolPolicy": {
  "outlook_send_mail": "blocked"
}
```

These controls cover the service at `microsoft365.mcp.claude.com`.